**Reading the ID of a deleted skill version from a Claude API response**

Code that needs to know which Skill Version was deleted will find that ID in two fields of the response to `DELETE /v1/skills/{skill_id}/versions/{version}`, the Claude API's Delete Skill Version endpoint. The two values in the returned `DeletedSkillVersion` object always match, so no information is lost by picking one. The shorter field, `id`, is deprecated. The field to read for the deleted version's ID is `skill_version_id`.